**Worked example: narrowing down a strange response on a message thread**

A developer runs a research assistant on `claude-sonnet-5-6` through the Claude API. It uses tools and a message thread, and it enables Resumable Messages, the beta feature (header `resumption-2026-10-08`) in which a request sends a resumption token to continue an unfinished turn. One turn stops short, and the developer works through three questions.

**Does a request rule or limit explain it?** Resumable Messages restricts the fields that a resuming request can change, sets a lifetime and a size for the token, and has stops that carry no token. A missing token can therefore be a known case. The developer's logs show no `resumption_request_changed` code in `error.details.error_code`, which would signal a difference from what the token allows or a `max_tokens` value that is too low. They also show no `resumption_token_unusable` code, which an expired token produces.

**Does a paired feature explain it?** Separate rules apply when Resumable Messages is used with the SDK, tools, message threads or the Message Batches API, and this application uses tools and a thread. To continue without a token on a thread, the application sends the full conversation in a new create request, unless it only adds a `user` message. If that request returns `thread_not_found`, it sends the full conversation in a new create request as well. The developer confirms that the code does both.

**What remains?** The response still matches nothing that the developer expects, so it should be reported. The developer takes the request ID of that response and sends it to support.